**New to vulnerability work here. What is the CISA KEV list, and how urgently does Anthropic say I should treat what's on it?**

KEV stands for Known Exploited Vulnerabilities. The CISA KEV catalog lists vulnerabilities that are confirmed to be under active exploitation. In "Preparing your security program for AI-accelerated offense," Anthropic recommends patching everything on the KEV catalog immediately. It singles out one group in particular: anything on the list that is reachable from a network should be treated as an emergency. The advice falls under Anthropic's first recommendation, closing the patch gap, which responds to the shrinking time between a published patch and an available exploit.